Astronomy hobbyists used to read running commentary from a telescope-planning agent as it queried sky charts and forecasts. The agent moved from Claude Haiku 5.5 to Claude Sonnet 5.6, and the paragraph-long notes disappeared from the screen.

The notes changed block type. Claude Sonnet 5, Sonnet 4.6, Sonnet 4.5, Sonnet 4, Haiku 5.5 and Haiku 4.5 return progress updates, the notes written between tool calls, in `text` blocks. Claude Sonnet 5.6 sends any update longer than a sentence or two in a `thinking` block, and such a block has no text by default. An interface that showed updates with `between_tools` on Claude Sonnet 5.5 loses them too.

To restore the commentary, set `display` in the thinking configuration to `"summarized"`, or to `"updates"` with the `thinking-display-updates-2026-08-18` beta header, and render non-empty `thinking` blocks.